When an owner needs only the reconciliation and the items it flags, without a refreshed forecast or a distributed close packet, Anthropic's small-business plugin routes the request straight to month-end-prep. Requests such as "close the books," "close the month," "month-end," "reconcile" or "send the close packet to my accountant," along with questions about why last month's revenue or margin moved, are triggers for the fuller month-end chain, the close-month skill.